Changing when or where a routine runs means editing it in the Slack channel, while changing how it works or its policy means opening a PR against the repo. Claude gives teams this reminder at the final gate of setup in Anthropic's oncall-kit, after reading the channel's standing work back as confirmation. The routines themselves are pasted in by a person, since they belong to the channel's members and should not be installed unseen. Both rules close Phase 4 of the `oncall-setup` skill.